Yuki has spent an hour with Claude Code in her terminal, and it has changed a dozen files. Scrolling through all those differences as plain text is tiring, and she would prefer to look them over in a graphical window without abandoning the session she has built up.

The `/desktop` command does this. It continues the current terminal session in the Desktop app, the standalone application for running Claude Code outside an IDE or terminal, where she can review diffs visually. Inside her running session she types:

```
/desktop
```

The command has prerequisites: it requires a supported platform and sign-in, so Yuki should confirm that her setup meets both before relying on it.